**New to the analytics API here. How do I see which member each connector usage row belongs to?**

Add `group_by[]=user_id` to your call to Get Connector Usage, the Claude API endpoint at `GET /v1/organizations/analytics/connectors`. That breaks usage out per member, and each row then includes a `user_id` field. The value is a tagged user identifier that looks like `user_...`.

If the request didn't group by `user_id`, the field is not present on the rows, which explains why a plain call shows no member information. Once you have an id from a response, you can pass it back to scope results to that person with `filter[]=user_id:user_...`. The endpoint is available to organizations on a Claude Enterprise plan and requires an API key with the `read:analytics` scope.